The lead developer of a beekeeping logbook app hears about a new Claude capability for shortening long chats and wonders how to try it before it is a regular part of the API. Beta headers are how Claude Platform handles this. A beta header opens access to experimental features and new model capabilities ahead of their arrival in the standard API.

`compact-2026-09-04` is one of them. It is required for compaction and preserved thinking, in which the API summarizes older turns and the thinking blocks in turns kept afterward can remain valid. That feature is in beta, on select models, through the Messages API.

With the Python SDK, the developer calls `client.beta.messages.create` and lists the header names:

```python
BETAS = ["compact-2026-09-04", "thinking-binding-controls-2026-08-01"]
```

Passing `betas=BETAS` sends both. The second name is needed for the `prefix_mismatch_behavior` setting, which controls what happens to a thinking block that fails its check.